Switching a Claude-powered app to a different model raises the question of whether its eval score will hold up there. A developer who wants to make the switch and bring the eval's main number back on the new model can run a hill-climb for exactly that purpose: run the eval, read the failures, change something, and repeat. When asked what the loop should optimize, the matching answer is the migration goal, stated as "move to the other model and recover the headline metric on it."